**Q: Does the On-Call Kit publish an ongoing status report, or do people have to ask?**

By default they ask. The `ONCALL.md` policy in Anthropic's On-Call Kit sets up no standing status service. When someone requests status, Claude answers from the open incident records plus health signals the team chose, for example merge-queue depth or error rates.

A team can opt in to the `weather` skill, routine 6 in `templates/routines.md`, which produces an event-gated standing report. (A skill is a markdown instruction file telling Claude how to do one job.) The report has four mood tiers: sunny, partly_cloudy, overcast and stormy. Their boundaries are set in the setup Interview, and the skill reads them and never invents them, per CLAUDE.md rule 15.